**Q: I was told you need the skill-creator plugin to make a Claude Code skill. Is there really no manual route?**

There is one. You can hand-write a skill by dropping a markdown file in `.claude/skills/` inside your project, for example `.claude/skills/verify-log-hygiene/SKILL.md`. Delba de Oliveira's July 22, 2026 article on verification loops says the simplest verification skill is a few lines of frontmatter plus a body of instructions. In the article's example, the frontmatter holds `name`, `description` and `allowed-tools`:

```
---
name: verify-log-hygiene
description: Check that error logs include the request ID and never
  include the request body. Use when the diff touches error handling
  or logging.
allowed-tools: [Read, Edit, Grep]
---
```

The instructions Claude follows come after the closing `---`.